# The federation rule object

When the Claude API's beta endpoint `POST /v1/organizations/federation_rules` succeeds, it answers with HTTP 200 and an object whose `type` is `"federation_rule"`. A federation rule is an authorization rule that binds an external OIDC identity to Anthropic. Its fields fall into a few groups.

**Identity and issuer.** The rule is identified by `id` and `name`, with optional free text in `description`. The issuer whose tokens the rule accepts appears as `issuer_id`, and its display name at read time as `issuer_name`.

**Conditions.** The `match` object holds what a verified JWT must satisfy. It can contain `audience`, `claims`, `condition` and `subject_prefix`, where `claims` maps claim names to string values. All populated matcher fields must pass. A separate `attributes` field is not yet supported and is always null.

**What the minted token is.** The granted scopes are in `oauth_scope`, and the lifetime is in `token_lifetime_seconds`. The `target` object says which identity the token acts as. A request supplies `service_account_id` and `type`, and the response adds `service_account_name`, shown here with a placeholder value:

```json
"target": {
  "service_account_id": "svac_01SDCCSbTxrXDpWc1phhtcfK",
  "type": "service_account",
  "service_account_name": "service_account_name"
}
```

Check `type` before reading the other fields of `target`.

**Workspaces.** Enablement is described by `applies_to_all_workspaces`, `workspace_ids` and the legacy single-workspace binding `workspace_id`. When `applies_to_all_workspaces` is true, `workspace_ids` is ignored at exchange time.

**History.** The timestamps `created_at`, `updated_at` and `archived_at` are paired with `created_by_actor_id`, `updated_by_actor_id` and `archived_by_actor_id`. A rule with `archived_at` set rejects token exchange.